# Choosing between the tool runner and a manual loop for streamed tool use in Python

A Python application that streams Claude API responses with tools can use the SDK's tool runner, which calls your functions for you, or a manual loop that you write around `client.messages.stream(...)`.

**Does streaming require a manual loop?** It does not. The runner, `client.beta.messages.tool_runner(...)` in the beta namespace, accepts `stream=True`. Each iteration then produces a stream of events for one turn, and `get_final_message()` on that stream returns the turn's accumulated message.

**When is the manual loop right?** Write one only when you are not using the tool runner and you need per-token streaming with tools.

**How is eager input streaming enabled?** This option delivers a tool's input while it is being generated. Its spelling depends on the approach:

| Approach | Setting |
|---|---|
| Tool runner | Decorate the function with `@beta_tool(eager_input_streaming=True)` |
| Manual loop | Put `"eager_input_streaming": True` in each user-defined tool definition |

**What does eager streaming cost?** The server stops validating the tool input. The Python SDK's parser is tolerant, and malformed JSON can come back as a silently truncated object. Validate the parsed input before the tool runs.

**Who handles paused turns?** A `stop_reason` of `pause_turn` means that a server-side tool hit its iteration limit. The runner resumes such turns on its own from version 1.1.0 of the `anthropic` package, while earlier releases do not, so check the installed version. In a manual loop you append the paused assistant turn and send the request again.